The `incidents` skill in the incident.io plugin for Claude covers reading and changing incidents in incident.io. Its scope includes an incident's status, severity, roles and fields. Updates, channel messages and the AI investigation fall within it too. The skill's description says to use it whenever working with an incident in any way.